# Questions and answers: public reference data, payer rows and scale in Anthropic's fraud-detection skill

These answers describe the fraud-detection skill of the healthcare plugin in the anthropics/healthcare GitHub repository.

**Where do the reference tables live?**
Each is a named table in `~/.claude/data/healthcare/fraud-detection/data-cache/reference/<q>/reference.duckdb`. The sibling file `reference.meta.json` holds provenance: sourceUrl, release, rows and fetchedAt. The `$CLAUDE_HEALTHCARE_DATA` environment variable replaces the parent directory `~/.claude/data/healthcare`.

**How do a payer's own exclusion and credentialing rows get in?**
They come from the `*_overlay` tables in `corpus.duckdb`. When `buildContext()` runs, those rows are merged onto `ctx.leie` and `ctx.revoked`. The matching public tables, `leie` and `revoked_providers`, are identity-keyed by NPI, the provider identifier.

**Why does `source-row.js` not read D3 and D10 rows from `reference.duckdb`?**
It pulls them from the overlay-merged ctx Maps instead, so that payer-supplied rows resolve alongside the OIG and CMS lists. The code-keyed tables (mue, ptp, pfs, aoc and coverage) work differently: they use real HCPCS and ICD-10 codes and pull straight from DuckDB.

**What changes with a very large claims set?**
Small corpora are loaded by `loadCorpus`, and detectors iterate over an array in memory. The documented scale path for 250K+ claims leaves the claims in-table and has each `dNN-*.js` detector file issue a DuckDB join:

```
CREATE TABLE findings_dNN AS SELECT … FROM claims JOIN <ref>
```

On that path, the adjudicate and synthesize agents query per NPI on demand and do not receive the full sweep. The reference tables that the joins need are already in place.